Within, the Claude marketplace plugin with the tagline "Explore your org's processes", includes four tools with "artifact" in their names. Two begin with `search_`: `search_artifacts` and `search_artifact_text`. The other two begin with `get_`: `get_artifact_content` and `get_artifact_details`. These four form the plugin's artifact tools, a group separate from its process tools.